**When setup of an AWS Marketplace organization finishes**

Completion of setup for a managed organization, meaning an AWS Marketplace one, is logged as its own event in Anthropic's Compliance API activity feed. The response object for it is `ManagedOrganizationSetupCompleted`. To retrieve just this event, pass its type, `managed_organization_setup_completed`, in the `activity_types[]` query parameter:

```
GET /v1/compliance/activities?activity_types[]=managed_organization_setup_completed
```